**Q: I maintain Java code that inspects Claude conversation history. What changes when reading a `MessageParam` in SDK v3? I can't find `_additionalProperties()` on it.**

In v3 of the Claude API Java SDK (API version `2026-10-21`), `MessageParam` is a union of one class per role. Calls to `role()` need no edit. `content()` now gives you a `MessageContentParam`. On the beta type it gives an `Optional<BetaMessageContentParam>`, since a beta system message may have no content, so handle the empty case.

The three underscore accessors, `_role()`, `_content()`, and `_additionalProperties()`, belong to the role's class now. Get that class from `asUser()`, `asAssistant()`, or `asSystem()`. For a user message:

```java
message.asUser()._additionalProperties();
```